**The clearing-threshold warning**

The clearing-threshold warning is a notice that the Claude API gives Claude when context editing (beta), which clears older content, runs together with the memory tool. As the context approaches the point where clearing begins, it tells Claude to save important information first. It is separate from the memory tool's own instruction that Claude save progress while working. Two models are exceptions: for Claude Opus 5.6 and Claude Sonnet 5.6 the API omits the warning, and developers should test whether Claude stores what it needs before the content is cleared.